**Classic projects and where their IDs come from**

A classic project in claude.ai is one that bundles chats, and its ID has the form `claude_proj_01KGp4eZNug9ri4kE35RSppq`, starting with `claude_proj_`. That ID differs from the one in the project's claude.ai URL. Three places provide it: a CSV export in claude.ai, the Analytics API, and the Compliance API. The beta Admin API endpoints for Claude Enterprise project tags use this ID to identify a classic project.